A platform developer at a freight brokerage is writing two rollout checklists for connecting internal shipment tools to Claude: one for the Kubernetes production cluster and one for a Linux test host. Both drafts currently jump straight from choosing a release to deploying it, and the developer wonders whether any earlier check is needed and whether it differs between the two environments.

MCP tunnels in Claude Enterprise call for a step in between: verify the release before deploying it. The Kubernetes cluster gets the tunnel through Helm and the Linux host gets it through Docker Compose, but verification is identical for both methods. The developer can therefore write that step once, place it ahead of deployment, and reference it from each checklist without maintaining a Helm variant and a Docker Compose variant.